Learners who want to test what they know about the Model Context Protocol (MCP) can take a quiz at the end of the advanced MCP course on Claude Academy. The quiz carries the title "Assessment on MCP concepts", and a completion badge is listed after it. Both belong to the closing part of "Model Context Protocol: Advanced Topics", which is called "Assessment and next steps".